**Optional field outcomes at a glance**

An optional field of a leaf version, with `user_profile_id` in version `0x02` as the example, is handled according to what the Activity Feed serves. A leaf is one event's entry in the Access Transparency transparency log (beta, Claude Compliance API).

| Served value | Result |
| --- | --- |
| Any string, `""` included | The key enters the leaf with that string |
| Omitted or `null` | The leaf has no such key |
| Any other JSON value | The verifier rejects the served event |

A leaf never contains an optional field set to `null`.